**Interview questions on returning tool results to the Claude API, with model answers**

**Claude's response holds three `tool_use` blocks. How do you reply?**
I send one user message with three `tool_result` blocks, and a `tool_result` comes first in the content. Splitting them across turns is the likely cause of Claude calling tools one after another instead of in parallel.

**May that message also carry text?**
The error `tool_use ids were found without tool_result blocks immediately after` asks for a result for every `tool_use` block, with results ahead of any text. The error `was found without a corresponding ... block`, following `stop_reason` `tool_use`, is tighter: one result per client `tool_use` block and no content after them.

**What does the second error mean?**
My follow-up request is keeping a waiting server tool from running. A server tool is waiting while its `server_tool_use` or `mcp_tool_use` block has no result block.

**How do you recognize a dropped tool definition?**
The message ends with ``but no `<name>` tool was provided``, where `<name>` is something like `web_search`, or with `is not available after the last message`.

**Suppose that ending appears and the previous `stop_reason` was `pause_turn`. Which fix applies?**
The first matching case applies, and the missing definition is checked first. I resend the same `tools` array, plus the same `mcp_servers` for an MCP tool. Without that ending, `tool_use` is checked next and means sending only `tool_result` blocks, and `pause_turn` comes last and means removing the user message I added.